Too many tool calls, or too few? A developer can adjust how readily a model like `claude-opus-5-5` reaches for Model Context Protocol (MCP) tools by writing guidance in the system prompt. Keep in mind that naming the service is not a precondition for a call: given a Jira server, the indirect "what's blocking the release?" can prompt one, as can the direct "search Jira for open bugs". This behavior applies to servers attached with the beta MCP connector in the Messages API.